**Translating Python accessors into `ant` commands**

*I know the Anthropic Python SDK's admin calls well and assumed the CLI spells things identically, so I wrote `api_keys` in my script. Is there a rule for converting names?*

The spelling differs, in a predictable way. Every Admin API command in the `ant` CLI starts from `ant beta:organization`. Sub-resources are joined with colons, and the underscores of the Python accessors under `client.beta.organization` become hyphens.

| Python SDK | `ant beta:organization` suffix |
| --- | --- |
| `.api_keys` | `:api-keys` |
| `.rate_limits` | `:rate-limits` |
| `.service_accounts` | `:service-accounts` |
| `.workspaces.members` | `:workspaces:members` |

The operation follows after a space, so your command is `ant beta:organization:api-keys list`. Both conversions apply together in `ant beta:organization:workspaces:rate-limits list`. The service account commands also need an `org:admin` OAuth token rather than an API key.